**Question:** One of our Claude Enterprise Owners entered a password on a phishing page. Clusters and hosts look untouched. We went through every MCP tunnel and recognized all certificates and tokens. What's left to do in the tunnel response?

**Answer:** Stop there, and tell the engineer who runs the tunnel stack. When an Owner's account is the only thing that could be compromised, the order is check first, archive second: you examine each tunnel and archive only one that carries an unknown certificate or token. Archiving is permanent, so the check matters.

Had a tunnel turned up something unknown, you would archive it and run the later compromise steps, such as revoking tokens and stopping the stack, for that archived tunnel alone.